**Change request: database swap for a self-hosted Claude Managed Agents rollback (Kubernetes)**

**Scope.** The backup is already loaded into `<database>_restored`. Three stages remain before the old server starts: swapping the databases, revoking outdated credentials, and stopping schedules and workflows. The third is needed only when the backup was taken on 0.20.0 or later. This request covers the first. `<database>` and `<role>` are the names in the server's connection string.

**Intended end state.** The current database is kept on disk as `<database>_upgraded`, and the restored copy answers to `<database>`. Because the name is reused, existing connection settings keep working.

**Preconditions.**
- Argo CD automated sync is disabled, since it could undo our changes or restart what we stopped. It stays disabled until all components run again and Argo CD's source matches the deployed state.
- Dispatchers, sandbox pods and servers are stopped.

**Access required.** Two logins: a database administrator and `<role>`.

**Step 1.** The administrator connects to the `postgres` database and runs:

```sql
ALTER DATABASE <database> RENAME TO <database>_upgraded;
ALTER DATABASE <database>_restored RENAME TO <database>;
```

**Step 2.** Switch to `<role>`, connect to `<database>`, and rebuild the statistics that PostgreSQL uses for query planning:

```sql
ANALYZE;
```

Warnings that mention system tables are not a failure and need no action.

**Known failure mode.** A rename can fail because a database is in use, for example by a connection pooler. The operator closes the connections listed in `pg_stat_activity` and then reruns whichever statement failed.